**Managed Agents: my session went idle. Is it finished?**

*New to this. I got `session.status_idle` on the stream. Does that mean done?*

It means the agent has stopped and is waiting for input, which may or may not be because it finished. Claude Managed Agents (beta) puts the reason in the event's `stop_reason.type`:

| Value | Meaning |
| --- | --- |
| `end_turn` | The agent completed its turn, or you interrupted it. |
| `requires_action` | At least one tool call needs your answer. |
| `budget_reached` | The session's tracked list cost hit its budget. |

For `end_turn`, send a `user.message` event whenever you have more work for the agent. Keep in mind that an interrupt you sent produces the same value, so `end_turn` alone doesn't prove the task ran to completion.